Consider an offboarding job that runs in CI and is meant to remove a departing admin from a Claude Platform organization. If the job signs in through Workload Identity Federation (WIF), that step is unavailable to it. The job could not invite the replacement admin or change an existing admin either. All three actions are closed to the kind of credential it holds, one that acts as a service account and is called a federated token.